**Reviewing a Kubernetes-to-Claude federation setup for excess reach**

A reviewer checking whether too many Kubernetes workloads can reach the Claude API through Workload Identity Federation can ask four questions. Does the subject name one namespace and one service account? Is an audience required? Does every namespace have a rule to itself? Where a cluster's public signing keys (its JWKS) were registered inline, does that issuer serve only one cluster? A "no" to any of them departs from recommended practice. All four serve a single goal, which is keeping the federation rule's `match` block as tight as the use case allows.